**Decision guide: reading availability labels next to Claude batch prices**

Some models priced for the Message Batches API carry a condition. Check it before you budget. Prices below are batch rates per MTok (million tokens), input first and output second.

**Is the model marked limited availability?** Claude Mythos 5.2, Claude Mythos 5.1 and Claude Mythos 5 are. Your organization can use them only after verification through an Anthropic program such as the Cyber Verification Program, and you request access by applying to the program matching your use case. Mythos 5.2 costs $4 and $20, the same as Claude Fable 5.2. Mythos 5.1 and Mythos 5 cost $5 and $25, the same as Claude Fable 5.1 and Fable 5.

**Is it a retired Opus model?** Claude Opus 4.1 is retired except on Claude Models on Google Cloud (Google managed) and Bedrock. Claude Opus 4 is retired except on Claude Models on Google Cloud (Google managed). Both are listed at $7.50 and $37.50.

**Is it a retired Sonnet model?** Claude Sonnet 4.5 is retired except on Amazon Bedrock (bedrock-runtime). Claude Sonnet 4 is retired except on Claude Models on Google Cloud (Google managed). Both are listed at $1.50 and $7.50.

**Does the price depend on the prompt?** For Claude Haiku 5.5 it does. Prompts of up to 100,000 tokens are billed at $0.05 and $0.25, and prompts over 100,000 tokens at $0.25 and $1.25. Claude Haiku 4.5 has one listed rate, $0.50 and $2.50, so Haiku 5.5 is cheaper at either prompt length.